**Q: My director wants to know whether Claude Code is paying off. I assumed that showing her our Google Cloud usage numbers would answer that. Is that enough?**

Usage numbers cover only part of it. According to the claude.com article "Manage costs and demonstrate ROI for Claude Code on Google Cloud", two activities go together: tracking actual use, and correlating those metrics to the value that your organization is getting from Claude Code. With both done, you can deliver the results to the stakeholders who need to analyze the return on investment (ROI) and business impact of using Claude Code. For your director, that means pairing the record of how Claude Code is used with evidence of the value that the usage produced.